An IT helpdesk bot vendor tags each prompt with the client company's name so it can tell whose request was whose. Its gateway also passes along whatever headers the clients' systems send.

Under Enterprise Frontier Safeguards (EFS), in beta (Preview on Google Cloud), the client is identified by a user profile. Every request on Claude Models on Google Cloud (Google managed) carries that profile's ID in the `anthropic-user-profile-id` header, so an issue with one end customer can be isolated from the others. The Python SDK sets the header from `user_profile_id`:

```python
from anthropic import AnthropicVertex

client = AnthropicVertex(project_id="my-project", region="us")

message = client.messages.create(
    model="claude-fable-5-2",
    max_tokens=256,
    messages=[{"role": "user", "content": "Hello"}],
    user_profile_id="uprof_011CZkZCu8hGbp5mYRQgUmz9",
)
```

Because the gateway forwards end customers' headers, it must overwrite `anthropic-user-profile-id` with the ID the vendor stored for that client.